# Reference card: reading a Claude text editor request field by field

Claude's text editor tool runs on the client side. Claude describes a file operation in a `tool_use` content block, and the application performs it. All such blocks have one outline:

```json
{
  "type": "tool_use",
  "id": "toolu_...",
  "name": "str_replace_based_edit_tool",
  "input": {"command": "...", "path": "..."}
}
```

The `input` object always has `command` and `path`, and each command adds fields of its own. Only four `command` values exist, spelled exactly as in the table.

| `command` | Job | What `path` points to | Additional fields |
|---|---|---|---|
| `view` | Read a file or list a directory | The file or directory to look at | `view_range` (optional) |
| `str_replace` | Make a precise edit to existing text | The file to modify | `old_str`, `new_str` |
| `insert` | Add text at a specific location | The file to modify | `insert_line`, `insert_text` |
| `create` | Write a new file | Where the new file should be created | `file_text` |

**The third column.** `view` is the one command whose `path` may name a directory, such as `src/`. With `create`, the value is a destination for a new file, such as `test_primes.py`.

**Two numbers with special meanings.**

- In `view_range`, lines are counted from 1, and an end line of -1 means "continue to the end of the file". The array `[24, -1]` asks for everything from line 24 onward.
- In `insert_line`, the number is the line after which the text goes, and 0 stands for the beginning of the file. A module docstring for `primes.py` would use `"insert_line": 0`.